A look-back window is the fixed span of past time that a Compliance API Activity Feed read covers again. An existing integration that ingests the whole feed needs two such windows added to catch late Security posture activities. The first spans 4 hours and is re-read on every run. The second spans 15 days and is re-read once a day, which also reads an activity that becomes queryable up to 14 days after its `created_at`. Both use the same paging loop and drop any activity whose `id` is already stored.